A senior frontend developer reviews every change to her team's shared notes for Claude Code, and she wants proposed edits in a form she can check line by line.

The claude-md-improver skill, part of the CLAUDE.md Management plugin in anthropics/claude-plugins-official, tells Claude to show three things for each change to a CLAUDE.md project context file: which file to update, the specific addition as a diff or quoted block, and a brief explanation of why it helps future sessions. The skill's example looks like this:

````markdown
### Update: ./CLAUDE.md

**Why:** Build command was missing, causing confusion about how to run the project.

```diff
+ ## Quick Start
+
+ ```bash
+ npm install
+ npm run dev  # Start development server on port 3000
+ ```
```
````

After she approves, the skill has Claude apply the changes with the Edit tool while preserving the existing content structure.